**Q: I'd love for our IT lead to look after Claude in Slack, but my understanding is that I'd have to make her an Owner of the whole Claude organization, which feels like a lot. Is there any middle ground?**

On the Enterprise plan there is. The **Claude Tag Admin** permission lets a member of your Claude organization administer Claude Tag without holding the Owner role. It is a permission in custom roles, and the role editor lists it under **Product controls**. An Owner has to set it up. A member whose custom role includes the permission is called a Claude Tag admin.

Some actions remain Owner-only, such as pairing or disconnecting Slack workspaces. If she only needs to set up one channel, add her as a channel manager instead.